# Troubleshooting: someone attested, but `attestation` is null

**Symptom.** An administrator attested to a security control, yet the entry for that control from Anthropic's Compliance API endpoint `GET /v1/compliance/organizations/{organization_id}/security_posture` shows `"attestation": null`.

**Cause.** The response displays only some attestations. On a manual control it shows Completed and Accepted risk. On an automatic control, where a check compares the current value with a recommended one, the only kind it ever shows is Accepted risk. A `null` therefore is no proof that nobody attested. Find out which value was saved and compare it with the cases below, which hold while the attestation is in effect.

**The value was Failed (`control_failed`).** This kind never appears in the response, but it can change the result. A manual control becomes `failed` in both `status` and `rating`, and so does an automatic control whose check passes. If the automatic check already fails, the `status` stays as the check gives it and the `rating` is `failed`.

**The value was Completed on an automatic control.** This is hidden as well. With a passing check, you see the check's own `status` and a `passed` rating. With a failing check, both fields read `failed`, even where the check would have given the status `review`. The Security posture page displays that same control as Passed.

**The value was Accepted risk on an automatic control whose check passes.** While the check passes on the accepted value, `attestation` is `null`, the `status` comes from the check, and the `rating` is `passed`. The accepted risk is visible, with status `failed_check_accepted_risk` and rating `passed`, when the check fails.

**Where to confirm.** The Activity Feed also records the kinds of attestation that this response omits, so look for the attestation there.